**Q: Writing the instructions for a model that will grade release-note drafts from our Claude API app. What wording matters most?**

Two things need to be in the prompt of that LLM judge.

First, state that length must not be rewarded for its own sake. Without that instruction, judges reliably prefer longer answers, an effect called verbosity bias.

Second, replace any open question such as "which is better?" with a concrete rubric of specific, checkable properties. For release notes, that could read:

```text
Do not reward length for its own sake.
Check each property:
- Every change in the input list is mentioned.
- No change is mentioned that is absent from the list.
```

Each line names something the judge can verify against the draft.